**Worked example: matching evidence requests to Drata tools**

Suppose a Drata user opens claude.com/marketplace/plugins/drata, the Claude marketplace listing whose tagline reads "Agentic Trust Management on demand.", and adds the plugin with the "Add to Claude" link. The user then wants to tidy up evidence records in the Drata platform. Each request below is paired with the tool whose name fits it.

1. *"Show me the evidence we have."* The fitting tool is Drata_listEvidence.
2. *"Open this particular item."* Drata_getEvidence is the get tool for evidence.
3. *"List the evidence artifacts."* Artifacts have their own list tool, Drata_listEvidenceArtifacts.
4. *"Add a new evidence record."* This maps to Drata_createEvidence.
5. *"Remove that artifact."* Drata_deleteEvidenceArtifact is named for this job.
6. *"Remove the evidence record itself."* A different tool, Drata_deleteEvidence, matches this request.

Those six steps use every evidence tool that the Drata plugin lists: one create tool, one get tool, two list tools and two delete tools.

Steps 5 and 6 show that evidence and evidence artifacts are deleted with separately named tools. Together these two make up half of the plugin's four delete tools. If the same user went on to ask for a risk to be removed, the matching tool would be Drata_deleteRisk, and for a vendor it would be Drata_deleteVendor. No other record type has a delete tool on the listing.